**Checking whether a fallback request ran fast or standard**

To learn whether a Claude API request with refusal fallback ran in fast mode or at standard speed, look in the response's usage data at `usage.speed`. Treat the streamed value with care: it is fixed at whatever the first event reported. If a fallback model picks up the response partway through the stream, that model's speed is not reported in any field.